An engineering lead who wonders whether Claude Code's NotebookEdit actions get rejected more often than its Write actions needs rates separated by tool. The same comparison can be made for Edit and MultiEdit, which completes the set of four tools. Acceptance and rejection figures for these Claude Code tools are the tool usage metrics of the Claude Code Analytics API, which belongs to the Admin API and reports daily aggregates.